Ten Claude models reject both `"disabled"` and `"enabled"` as the `thinking` type in the Messages API, returning a 400 error for each: Claude Fable 5.2, Mythos 5.2, Opus 5.6, Sonnet 5.6, Opus 5.5, Sonnet 5.5, Fable 5.1, Mythos 5.1, Fable 5 and Mythos 5. All ten use adaptive thinking, where Claude determines whether and how much to think, when a request has no `thinking` field. They also accept it spelled out:

```json
{
  "model": "claude-opus-5-6",
  "thinking": {"type": "adaptive"}
}
```